Mei, a bioinformatician, sits at her screen prompting an AI one step at a time through a routine analysis. As soon as she leaves for a seminar, the work stops.

The Claude Academy course AI Fluency for Scientists (beta) names the cause: in a chat, the user directs every step, so the AI saves time only while the user is there. Its section "Learn to work agentically" teaches the alternative, which is handing over a whole workflow, and it also covers how to know whether the result can be trusted.

By the end of that section Mei would have two things. One is a tested skill that does part of her work the way she would do it. The other is an agent that reports on her field every week.